# Prompt Review: A Request to Claude for a Card and Flyer

**Draft under review**

> Make a business card and a flyer for my coffee shop. My style guide is attached.

**Comment 1: the assets have no specifications.** Compare the example prompt in Claude Academy's "Create brand assets" use case. It sets dimensions (3.5" × 2" for the card, 18" × 24" for the flyer), lists contact details, names print specs (32pt cardstock, soft-touch coating, bleeds and crop marks) and describes the desired aesthetic. Bleeds are artwork running past the trim edge, and crop marks show where to cut.

**Comment 2: nothing guards the layout.** Audit instructions belong in the first message. They prompt Claude to check its work thoroughly on the first attempt, which cuts down on revisions.

**Comment 3: Claude is not asked to judge the result.** A prompt can tell Claude to evaluate and grade its own work against the stated standards and to keep iterating until the designs meet them. The Claude Academy example closes this way.

**Revised prompt**

> I need two things for my coffee shop, Morning Ritual: a 3.5" × 2" business card and a matching 18" × 24" flyer. The card shows 125 Hudson Street, New York, NY 10013, morningritualnyc.com and a QR code to the website. Print specs: 32pt cardstock, soft-touch coating, bleeds and crop marks. Follow my uploaded style guide exactly, with a dawn-inspired, hand-crafted feel. Make sure no elements overlap, nothing extends past the bleed area, all text stays within safe margins, and the QR code has clear space around it. Evaluate and grade your work against these standards, and iterate until they are met.